The decisions on Mei-Ling's desk are larger than one button. As lead designer for a logistics dashboard, she has to fix the page frame, text sizes, colors and how tightly everything is packed.

Four example topics in the design-playground template fit these decisions. The template is part of the playground skill in the Playground plugin (GitHub repository anthropics/claude-plugins-official), which creates single-file HTML explorers with controls, a live preview and a prompt to copy. The layout builder covers sidebar width, content max-width, header height and grid. The typography scale covers base size, ratio, and line heights across h1-body-caption. The color palette generator starts from a primary hue and derives secondary, accent and surface colors. Dashboard density uses an airy-to-compact slider that scales everything proportionally, so Mei-Ling could judge the packing of the whole screen with one control.